**Connecting a hook function to an event**

After writing an async hook function such as `my_hook`, a developer ties it to an event in the Claude Agent SDK for Python. The `hooks` option of `ClaudeAgentOptions` is a dict whose keys are event names, for example `"UserPromptSubmit"`, and whose values are lists. Those lists hold wrapper objects around the hook functions, and the wrapper class is `HookMatcher` from `claude_agent_sdk`.

```python
from claude_agent_sdk import HookMatcher, ClaudeAgentOptions

matcher = HookMatcher(matcher=None, hooks=[my_hook])
options = ClaudeAgentOptions(hooks={"UserPromptSubmit": [matcher]})
```